**We set `codeSessionRetentionDays`, so I figured SSH and WSL sessions get cleaned up too, remote files included. True?**

Neither part holds. In Claude Desktop on third-party (3P), automatic deletion leaves Code sessions on an SSH host or in WSL alone unless you set `codeSessionRetentionIncludeSshAndWsl` to `true`, in the same source as `codeSessionRetentionDays`.

Even with that key, every file on the SSH host or inside the WSL distribution stays, including worktrees and Claude Code's own transcripts.

The key requires version 18.19841.0 or later. Update each device before adding it, because a version that doesn't recognize the key can turn off other settings. Users get no warning of the deletion, and the app can't restore a deleted session.